Whether a class in the Anthropic Java SDK needs OkHttp tells you which artifact ships it. `AnthropicOkHttpClient` and `AnthropicOkHttpClientAsync` are exposed by the artifact that depends on OkHttp, `anthropic-java-client-okhttp`. `AnthropicClient`, `AnthropicClientAsync` and the classes implementing them can run on any HTTP client. They sit with the SDK's core logic in the OkHttp-free artifact, `anthropic-java-core`.